A command-line helper for a utility company's admins looks up a collection of Claude plugins from whatever identifier the admin types. Every failure prints "not found," which confused someone who had typed the collection's name, `engineering-tools`.

The Claude Enterprise Plugins API distinguishes the two mistakes. A `marketplace_id` that lacks the `marketplace_` prefix returns `400`. An ID that has the prefix but does not resolve returns `404`, and so does one that belongs to another organization.

For `GET /v1/organizations/plugin_marketplaces/{marketplace_id}`, the helper can check the prefix before sending and explain that IDs look like `marketplace_01VbNcMxZaSdFgHjKlQwErTy`. On `404`, it can say that no such marketplace was found in this organization. Valid IDs come from `GET /v1/organizations/plugin_marketplaces`, which lists the organization's marketplaces and members' personal ones.